**Cache reads on our Claude app fell off this week according to the usage numbers. Do I just shrug and accept the higher spend?**

No. A drop in cache reads calls for hunting down the specific invalidator, the particular thing that broke the cache. That hunt depends on knowing what a healthy cache loop looks like in the usage fields, such as a nonzero `cache_read_input_tokens`, so that you can recognize a departure from it.

Start with the basics: are cache breakpoints still set, and has dynamic content crept into the cached prefix? Then review recent decisions. Claude's cache is per-model, and on the Messages API a mid-conversation change of the top-level effort can invalidate all or part of it. Once you have fixed the cause, verify cache health again, as you should after every change.